`morning-plant-pulse`, in the Claude for Manufacturing plugin, counts a duplicate key by the rows that collide at the tab's grain of work order, shift and production day, taken from the query. In the skill's example, WO-88201 has three rows: two of them (509 and 480 good, both 07:00) are the duplicate, while the 95 on the 23:00 shift is its own shift. Claude states both numbers, the total rows and the colliding rows, and the figures block shows the filter.